`loginSsoOrgDomain` is the device management (MDM) setting that sets Claude Desktop's one-click sign-in. One-click sign-in doesn't check the identity provider's SCIM directory, so an unlisted person can reach a provider set to "Only people in its SCIM directory" this way, though they're refused after signing in. An organization that wants a setting naming one identity provider should ask its account team. This matters for split domains, in beta for parent organizations enrolled in centralized management, on Enterprise plans and Claude Platform.